**The cookbook's PTC agent and its per-call log**

The PTC agent in the November 2025 Claude Cookbook is a Python agent for Programmatic Tool Calling, the Claude API feature in which Claude's code calls tools from the Code Execution environment. It detects tool calls that originate from that code and logs each as "[PTC] Tool called from code execution environment: <tool name>". It writes one line per Tool Use block, the response entry for a single tool call. A `claude-sonnet-4-6` response with three such blocks produced:

```
[PTC] Tool called from code execution environment: get_custom_budget
[PTC] Tool called from code execution environment: get_custom_budget
[PTC] Tool called from code execution environment: get_custom_budget
```